**Database migration tool needs maybe 40 minutes. Which way of serving it won't get cut off?**

Make it a custom tool and answer it from your own code, without `EnvironmentWorker` and without the session tool runner. In a Claude Managed Agents session with async tools (created with `async_tools={"type": "enabled"}`), calls keep their time limits, and the limit depends on how the call is served:

- `bash`: about 5 minutes.
- A custom tool served by `EnvironmentWorker` or the session tool runner: 325 seconds.
- A custom tool that your code answers with neither helper: no limit.

Only the third option fits 40 minutes. Your client sees the `agent.custom_tool_use` event, runs the migration, and sends a `user.custom_tool_result` with the call's ID in `custom_tool_use_id` when the work is done.